A video-editing shop keeps working data in its own folder layout on a Mac and would like an editing agent's remembered project notes to live there as well.

Claude Managed Agents (beta, Claude API) allows it. A self-hosted worker puts memory stores under `/mnt/memory`, and on macOS `/mnt` is a symbolic link defined in `/etc/synthetic.conf`. The usual line is added with:

```bash
printf 'mnt\tSystem/Volumes/Data/mnt\n' | sudo tee -a /etc/synthetic.conf
```

That location is only one option. To use another, the shop changes the path in the line to match the directory that holds `memory`, and makes the worker's user the owner of `memory`.

A custom path leaves tested ground. Anthropic has tested only `/System/Volumes/Data/mnt`, and tested the setup on macOS 26.7.1 with the `ant` CLI worker. The shop can check its result with `ls -ld /mnt /mnt/memory`.